# Decision guide: can this project use Claude structured outputs?

Structured outputs make Claude return JSON that follows a schema you supply. Three questions settle whether the feature is available to a project and on what data retention terms.

**Which platform serves the requests?** The feature is stable on each of these:

- Claude API
- Amazon Bedrock
- Amazon Bedrock (bedrock-runtime)
- Claude Platform on AWS
- Claude Models on Google Cloud (Anthropic managed)
- Claude Models on Google Cloud (Google managed)
- Microsoft Foundry

**Which model is called?** Choose one from the supported set:

| Family | Model IDs |
|---|---|
| Fable | `claude-fable-5-2`, `claude-fable-5-1`, `claude-fable-5` |
| Mythos | `claude-mythos-5-2`, `claude-mythos-5-1`, `claude-mythos-5`, `claude-mythos-preview` |
| Opus | `claude-opus-5-6`, `claude-opus-5-5`, `claude-opus-5`, `claude-opus-4-8`, `claude-opus-4-7`, `claude-opus-4-6`, `claude-opus-4-5-20251101` |
| Sonnet | `claude-sonnet-5-6`, `claude-sonnet-5-5`, `claude-sonnet-5`, `claude-sonnet-4-6` |
| Haiku | `claude-haiku-5-5`, `claude-haiku-4-5-20251001` |

**Does zero data retention (ZDR) apply?** Eligibility is qualified, and restrictions apply to Covered Models. Your prompts and Claude's outputs are not stored. The JSON schema is the only thing cached, and it is kept for up to 24 hours since its last use.

Those ZDR terms extend to strict tool use, which is turned on by setting `strict: true` on tools. Strict tool use runs through the same grammar pipeline as structured outputs, so a project choosing between the two features faces the same retention terms either way.